A construction estimator has been working with Claude for Excel since morning on a bid workbook, going tab by tab through materials, labor and equipment. He worries that such a long exchange will hit a limit on how much Claude can hold at once. His habit from other tools is to stop every so often, write his own recap and paste it into a fresh chat.

Claude for Excel handles long sessions for him through auto-compaction. Longer conversations are automatically compacted into new conversations to avoid running out of context, meaning the material Claude can work with in one conversation. Because the add-in does this itself, he can keep going with the bid instead of timing his own recaps.

Compaction concerns conversation length only. His use of Claude for Excel is still subject to the usage limits of his Claude account.